Rafael is adding a history panel that shows past runs of the "Forward Bug Reports to Engineering" operation. The panel is always empty, although the log files on disk contain entries.

His code calls an unfinished method. In the Actions Specification (v2) of the email-agent demo in the anthropics/claude-agent-sdk-demos repository, the TypeScript `ActionsManager` class declares `getTemplateLogs` only as a stub:

```typescript
async getTemplateLogs(templateId: string, limit: number = 50): Promise<ActionLogEntry[]> {
  return [];
}
```

It takes the ID of an action template (the pattern behind a one-click operation) and a `limit` that defaults to 50, but it returns an empty array for any arguments. Rafael has to write the body himself. A real implementation would read the JSONL log files in `agent/custom_scripts/.logs/actions`, which hold one JSON line per execution, and filter the entries by `templateId`, similar to `ListenersManager.getListenerLogs()`.